**quote-build on volatile prices, stale history, mismatches and dates**

The `quote-build` skill in Anthropic's Claude for Manufacturing plugin gives Claude rules for data that could mislead. A volatile material price is cited as of its date, and the quote gets a validity caveat. Stale cost history is cited figure by figure as of the date each work order closed. Currency or unit mismatches between the RFQ (request for quote) and the plant's cost data are surfaced rather than converted silently. If the requested date is impossible, Claude never quietly quotes a date the shop cannot hit.